Frontmatter and body are the two parts of a Markdown agent file for `ant apply` (`ant` CLI 1.30.0 or later). The frontmatter, the block between the `---` lines, carries the Claude API agent's configuration fields, such as `name`, `model`, `tools`, `skills`, and `multiagent`. Everything below it becomes the system prompt. `ant apply` infers that the file is an agent from its path under `agents/`. Here is `agents/summarizer.md`:

```markdown
---
name: Summarizer
model: claude-opus-5-6
---

You are a helpful assistant that writes concise summaries.
```